**If I turn off the install-as-app option for Claude artifacts, does it uninstall everyone's apps and wipe the permissions they granted?**

It doesn't. Installing artifacts as apps is a beta that you control through organization settings on Claude Team and Enterprise plans or through device policy (MDM). When you turn one of these settings off, apps that are open close and the programs they started stop. The beta's listed limits include exceptions to this, so don't assume everything stops in every case.

Installed apps remain, and so do the permissions people gave them. Both work again if you turn the setting back on.